The workflow of the `fraud-detection` skill in anthropics/healthcare runs in three stages: Detect, Adjudicate and Synthesize. Detect is a deterministic sweep, `scripts/screen.js`, that involves no model at all and writes its results to `referrals.detect.json` in the run directory, `$FRAUD_OUT_DIR`. Synthesize assigns one agent to each provider to write the investigator narrative, and it also performs novel-lead discovery with adversarial verification.